A chase draft is the follow-up email that the supplier-quote-request skill, in the Claude for Manufacturing plugin, prepares for each supplier past due, for the buyer to send. It appears between delimiters:

```
=== SUPPLIER CHASE — SENDABLE — VEND-5141 Example Metalworks ===
…
=== END ===
```

The draft restates the event reference, the package, the original due date and a new date the buyer chooses, which is either asked for or left blank to fill in. The chase is recorded as drafted, and as chased only when the buyer says they sent it.